Thinking titles, the status lines streamed by the Messages API while Claude thinks, are in beta on the Claude API, Amazon Bedrock, Claude Platform on AWS, Claude Models on Google Cloud (Anthropic managed and Google managed) and Microsoft Foundry. One caveat concerns Amazon Bedrock's `bedrock-runtime` endpoint: Claude 4.6 and earlier models there might reject the `thinking-display-titles-2026-12-01` header with a 400 error. The remedy is to omit the header and pick another display value.